**I figured I could run a script with `!` in Claude Code and answer its "Are you sure?" prompt when it appears. Any problem with that?**

There is a real one. The `!` prefix puts you in shell mode, which runs a shell command directly, but in the Claude Code CLI you can't type into that command while it runs. The prompt won't get your answer. Lacking your input, the command might carry on with its default answer, and that default can be yes. A password prompt has the same problem, because the command might continue with an empty password. Anything that asks for a password or a confirmation should be run in a separate terminal.